**Classifying controls without a kind field**

To group Security posture controls from the Claude Compliance API by kind, code has to infer it, since the response states no kind. For a failed control, the absence of a current value is the signal, as in this Python test:

```python
is_manual_failure = c["status"] == "failed" and c["current_value"] is None
```

Most other statuses point to one kind by themselves. The inference does not work for a control that does not apply or whose setting could not be read: `not_applicable` and `not_evaluated` fit automatic, manual and information-only controls alike.